**We're thinking of giving every one of our customers their own nightly cron agent on Claude Managed Agents. There could be a few thousand of them eventually. Will we hit a ceiling?**

You will, at 1000. A scheduled deployment is the Managed Agents object (beta header `managed-agents-2026-04-01`) that runs an agent on a recurring cron schedule and creates a session each time it fires. An organization can have a maximum of 1000 scheduled deployments. The limit is counted per organization, so one deployment per customer fits up to 1000 customers, minus any deployments you run for other work. If your plan calls for more than that, contact Anthropic support to ask for more.